Turning on **Auto-connect with your identity provider** doesn't replace an existing click-based sign-in to a managed MCP server in Claude Desktop versions before 20.24353.0 (the switch itself needs 20.10192.0 or later). The user's own sign-in continues for as long as it lasts. A user can change over by hand, in which case the identity provider is asked first and the browser is the fallback if that fails. The steps are to open the server's page, click **Disconnect**, and then click **Connect**.